A DevOps engineer moves the company's skill files to a new host, edits only the links, and sees that open Claude panes in Excel don't react. She wants to know which edits the add-in notices.

In Claude for M365 on third-party platforms, a user action such as opening a list of skills triggers a call to the bootstrap endpoint. The add-in then reloads the `skills` array if an entry might have changed:

| Entry | Counts as changed |
| - | - |
| With `sha256` | `sha256`, `name`, or `description` differs |
| Inline `content`, no `sha256` | `content`, `name`, or `description` differs |
| `url`, no `sha256` | Always |

Her entries carry `sha256`, and for those a different `url` alone doesn't count. Added, removed, or reordered entries count, as does one that failed to load last time. Past the limit of 200, only a change in the number of entries counts.